**Q: What can a hookify rule react to? Only shell commands, or other things too?**

Rules in Anthropic's hookify plugin support five event types, set in the `event` field of the rule's frontmatter:

- `bash` triggers on Bash tool commands.
- `file` triggers on the Edit, Write and MultiEdit tools.
- `stop` triggers when Claude wants to stop, and is meant for completion checks.
- `prompt` triggers on user prompt submission.
- `all` triggers on all events.

Shell commands are therefore one of several options. A rule that watches for `console\.log\(` in edited code uses `event: file`, while a rule that checks whether tests were run before Claude stops uses `event: stop`.